**The Required setting on a request header**

**Required** is a per-header choice under **Request headers** in Claude's **Add custom connector** dialog, used when adding a remote MCP server by URL. It decides what happens when the header has no stored value. A required header that lacks a value at connection time causes the connection to fail. An optional header that lacks a value is left out of the request that Claude sends.